`workflow_run.status_idle` names the run that paused and leaves out the cause. In Claude Managed Agents (beta), this event of a dynamic workflow run carries `workflow_run_id`, and the state it reports is called `idle`. Hitting the session budget is an example of what pauses a run, though the event looks the same whatever the reason. Delivery has an exception too: when the pause comes after an interrupt, the event might not be sent.